An IAM policy that allows only `Get*` and `List*` on Claude Platform on AWS does not grant reads of compliance review data, even though those routes use HTTP `GET`. Fetching an item at `/v1/compliance/review/items/{id}` needs `RevealAccountComplianceReviewItem`, and notices at `/v1/compliance/review/notices` need `RevealAccountComplianceReviewNotices`. Cases, whether listed at `/v1/compliance/review/cases` or read singly at `/v1/compliance/review/cases/{id}`, share `RevealAccountComplianceReviewCases`. Each of these `Reveal` actions takes the `aws-external-anthropic` prefix.